At a video-production studio, a Mac developer keeps an Objective-C review app in which editors meet clients over Zoom. He wants to log whether Zoom's AI assistant is on and is unsure what types the calls give back.

For the Zoom Meeting SDK on macOS, the partner-built Zoom plugin for Claude (in Anthropic's knowledge-work-plugins repository) spells this out in its AI Companion reference. The app calls `[[ZoomSDK sharedSDK] getMeetingService]`, then `[meetingService getAICompanionController]`, which returns a `ZoomSDKMeetingAICompanionController`. On that controller, `isAICompanionEnabled` returns a `BOOL`, and `getAvailableFeatures` returns an `NSArray` of `NSNumber` values.

```objc
#import <ZoomSDK/ZoomSDK.h>

ZoomSDKMeetingService *meetingService = [[ZoomSDK sharedSDK] getMeetingService];
ZoomSDKMeetingAICompanionController *aiController = [meetingService getAICompanionController];

BOOL isEnabled = [aiController isAICompanionEnabled];
NSLog(@"AI Companion enabled: %d", isEnabled);

NSArray *features = [aiController getAvailableFeatures];
for (NSNumber *feature in features) {
    NSLog(@"Feature: %@", feature);
}
```

His loop should therefore treat each feature as an `NSNumber`.